**Background commands in my unattended Claude Code sessions hit a limit at 30 minutes. Can I extend that without loosening foreground timeouts?**

Yes, on Claude Code v2.1.336 or later. Set `BASH_DEFAULT_BACKGROUND_TIMEOUT_MS` to a number above `1800000` milliseconds, and the 30-minute default time limit for background commands in unattended sessions rises. Foreground timeouts don't change. This `settings.json` entry asks for one hour:

```json
{
  "env": {
    "BASH_DEFAULT_BACKGROUND_TIMEOUT_MS": "3600000"
  }
}
```

Two restrictions apply. The value can't exceed the background maximum, which is 2 hours by default, and Claude Code ignores the variable in a `-p` (non-interactive) run whose prompt you pass as text.